**Q: Claude has been editing files for a while and I've lost track. What's the quickest way to see what changed, inside Claude Code?**

Run `/diff`. This Claude Code command lets you review the changes in your working tree, and the edits Claude has made so far are included among them. Note that the scope is the working tree, so it isn't limited to Claude's edits. It fits well as a check before you ship. If you also want the changes examined for correctness bugs, follow it with `/code-review`, which checks the current diff and can apply its findings when you pass `--fix`.